How little can you tell Anthropic about a customer of your Claude-based product and still have that customer's requests attributed separately? You can send nothing at all. Identifying information isn't required, and details such as a name or metadata are left to your choice, like every other field. On the Claude API, the smallest request is `POST /v1/user_profiles` with an empty JSON object:

```json
{}
```

It still returns a user profile and the `uprof_` ID that goes with it.